# 1-hour cache duration for batches with shared context

The 1-hour cache duration, an option of Claude's prompt caching, is worth considering for Message Batches in which the requests have context in common. A batch sent to the Message Batches API can need more than 5 minutes to process, and the longer duration can give better cache hit rates across that period. The suggestion is specific to batches whose requests share context.